Prompt engineering for Claude has three prerequisites that Anthropic recommends, according to a reference answer in the evaluation set of the July 2024 Claude Cookbook guide "Retrieval augmented generation". A reference answer is the expected response that generated answers are graded against. The first prerequisite is a clear definition of success criteria. The second is a way to test empirically against those criteria. The third is a first draft prompt to improve.